Two engineers at a game studio compare notes. Henrik's locally entered Claude settings stopped having any effect after IT rolled out a policy, while Amara, in a group with a different policy, can still edit hers.

Claude Desktop on third-party (3P) decides between a managed source, such as an MDM profile or registry policy, and the local file by looking at which keys the managed source sets. The dividing line is a group called app-behavior keys.

Henrik's policy sets at least one key outside that group. In that case the managed configuration takes effect and locally written values are ignored, so his change has to go through IT.

Amara's policy sets only app-behavior keys. Her configuration stays local and user-editable, with one exception: the keys that Claude Desktop takes from the managed source alone are not hers to change locally.